**Can I treat a Claude Message Batch as finished the moment my cancel call returns? My Python cleanup code assumes so.**

No. Right after you cancel a batch in the Message Batches API, its `processing_status` is `canceling`, which means the cancellation has started but hasn't been finalized. The status becomes `ended` later. Wait for it with the polling loop you would use for a batch that completes normally, calling `client.messages.batches.retrieve` until the status changes:

```python
import time
import anthropic

client = anthropic.Anthropic()
MESSAGE_BATCH_ID = "msgbatch_01HkcTjaV5uDC8jWR4ZsDV8d"

client.messages.batches.cancel(MESSAGE_BATCH_ID)

while True:
    message_batch = client.messages.batches.retrieve(MESSAGE_BATCH_ID)
    if message_batch.processing_status == "ended":
        break
    time.sleep(60)
```

Move your cleanup step so that it runs after the loop exits.